An agentic workflow built on Claude Code should be able to keep iterating on a code change until it passes, and to flag the change for human review when it cannot pass. For that to work, every condition applied to a change should be checkable with no human in the loop. Taken together, the chosen conditions should supply the strongest cumulative evidence that the change is correct against the intended end state, called the target. Anthropic's September 2026 code modernization guide names this set of conditions the certificate.